Customers of a penetration-testing service keep asking support whether they should keep waiting on Anthropic's decision. Mireille, who writes the support tool, needs wording for "still in progress" and for "closed".

She can take it from `programs.cyber.status` on each customer's Claude API user profile, which reports standing in the Cyber Verification Program. When nothing is `active`, two values remain:

- `pending`: the profile is not in the program yet, and something is still awaited. Either an application or enrollment is under review, or what Anthropic approved does not yet apply to this profile.
- `rejected`: the profile is not in the program and nothing is awaited, because Anthropic declined or withdrew an earlier approval.

Her tool should retrieve the profile, because list and update responses can show a status other than `active` for a profile that is `active`. Beta headers `user-profiles-2026-09-04` and earlier omit `programs`.